**During express admin setup for a Claude connector, should my server accept any issuer URL as long as a real admin approved it?**

Administrator approval alone isn't sufficient. In express admin setup for Enterprise Managed Auth (auto-connect, on Claude Team and Enterprise plans), Claude sends your setup endpoint the issuer that a workspace should trust:

```json
{"ema_issuer": "https://identity.anthropic.com/issuers/<issuer-id>"}
```

Refuse that issuer in two cases. One is an issuer already registered to another customer's workspace, for which the error is `issuer_in_use`. The other is an issuer that is neither a Claude issuer URL nor the workspace's own single sign-on issuer. To refuse, change nothing and return a `4xx` status with `error` and `error_description`, which Claude shows to the administrator. Test both refusals before launch.